To see which Claude Managed Agents exist when working through Amazon Bedrock, a client sends an HTTP GET request to the Bedrock host for its AWS Region. That host follows the form `https://bedrock.$AWS_REGION.amazonaws.com`, and the path appended to it starts with an `/anthropic` prefix. The operation, currently in beta, is called List Agents:

```
GET /anthropic/v1/agents
```